**Q: Do user profiles affect whether I can read a flagged message later? And is that the same on every platform?**

They can cause a lasting 404 on a Safety Cases API message read, and the details differ by platform.

On Claude Platform, there are two possible causes. Either the message was sent with a user profile and your credential can't read such messages, or the `anthropic-user-profile-id` header doesn't match the message.

On Claude Platform on AWS or Claude Models on Google Cloud (Anthropic managed), having sent the message with a user profile is itself a possible cause of the 404.

In every case, check the limits on message reads and retry later first. If the message stays unreadable, investigate it another way.